Token polling is how a device collects its tokens in Zoom's Device Authorization Flow. As the Zoom plugin's OAuth flows guide describes it, the device sends `POST /oauth/token` every `interval` seconds, where `interval` is a value returned earlier by the Zoom OAuth server along with the `device_code`. Each request carries the device grant type and that `device_code`, and the device repeats it until success or timeout.

```
POST /oauth/token
grant_type=urn:ietf:params:oauth:grant-type:device_code
device_code={DEVICE_CODE}
```